**Same request body, different outcome on Opus 4.7 and Sonnet 5.6. Why?**

We route traffic between models over API version `2023-06-01`. The payload includes `temperature` at its default value. Claude Opus 4.7 answers 400 and Claude Sonnet 5.6 doesn't complain.

**Answer:** Newer Claude models refuse the sampling parameters (`temperature`, `top_p`, `top_k`) in two different ways. Opus 4.7 and later return a 400 whenever a request carries one of them at all, even set to the default value. Claude Sonnet 5.6, Sonnet 5.5, Sonnet 5 and Haiku 5.5 reject only non-default values, which is why your default got through there. For a payload shared by both groups, leave the keys out. Note that API version `2026-10-21` rejects all three parameters on every model, Sonnet 5.6 included.